A platform engineer, Kwame, runs Claude Code through Microsoft Foundry on a network whose outbound rules block traffic to Anthropic. He needs Claude Code to fetch public documentation pages there.

The obstacle is the WebFetch domain safety check, which runs by default and sends each requested hostname to `api.anthropic.com` before fetching. The Boolean setting `skipWebFetchPreflight` skips that check. It is meant for environments that block traffic to Anthropic, such as Amazon Bedrock, Google Cloud's Agent Platform or Microsoft Foundry deployments with restrictive egress, and it works in any settings file:

```json
{
  "skipWebFetchPreflight": true
}
```

Skipping has a cost: WebFetch then attempts any URL without consulting the blocklist. If Kwame needs to limit which domains WebFetch can fetch, he should pair the setting with `WebFetch` permission rules.